No custom image is built for the sample MCP server in the quickstart for MCP tunnels, a Claude Platform research preview. A `python:3.13-slim` container with `working_dir: /app` gets the server script through the read-only mount `./hello_server.py:/app/hello_server.py:ro`. At startup it executes `sh -c "pip install --quiet mcp && python hello_server.py"`, so the `mcp` package is installed just before the server runs. In `docker-compose.yaml`, this service is called `hello-mcp`.